**Keeping Claude apps gateway healthy through an RDS failover**

A short database outage, for example an Amazon RDS failover, does not have to make Claude apps gateway tasks on ECS Fargate fail their `GET /readyz` health check. In the worked AWS example, this Claude Code gateway keeps session state in RDS for PostgreSQL. To have tasks continue to pass the check during such an outage, set `readiness_grace_seconds` in the `store` block of `gateway.yaml`. The sample config includes the line as a comment, ready to be enabled:

```yaml
store:
  postgres_url: ${GATEWAY_POSTGRES_URL}
  # readiness_grace_seconds: 300
```